Tom runs a surf school in Australia and wants to tell his wife how the month went without handing her a spreadsheet. Step 7 of the month-end-prep skill, in Anthropic's Small Business plugin, is written for that reader. It tells Claude to write a plain-English profit and loss (P&L) narrative of the kind an owner would share with a spouse or accountant, "not a CFO memo," aiming for 150–250 words.

The narrative avoids jargon and defines anything that isn't plain English, so "MoM" is explained as month over month. Its headline uses a currency code, never a bare symbol. The skill's example reads: "March came in at AUD 12,400 net, up 6% from February."

Tom gets this narrative only after he explicitly confirms at the sign-off gate in Step 6.